Catching critical bugs before production is one of the uses given for CodeRabbit, the Claude-powered code review platform. The method is an AI code review applied to every pull request (PR). In the words of the product's Claude Marketplace listing, a team can "run the most thorough, agent-agnostic AI code review on every PR, catching critical issues that others miss." That comparison with other reviewers is the listing's own claim.